A graduate student named Amara uses her university address, which ends in .edu, to request a login link for the Claude Console. Nothing arrives, even after she has searched her spam and junk folders for mail from @mail.anthropic.com and tried again a few minutes later. Her type of address may be the reason. People who use business, government, or .edu email and don't receive the Claude Console login email may need to contact their IT department to adjust email security settings. Amara's next step is to ask the university's IT staff to review those settings, telling them that the message comes from @mail.anthropic.com with the subject line "Secure link to log in to Claude Console."